An impatient backend developer, Femi, asks Claude Code for the postmortem report in an agent workshop before he has built anything else. Claude Code says that an earlier step is unfinished, builds that one, and leaves the later placeholder functions alone.

That is what the CLAUDE.md of "Ship Your First Managed Agent", the Claude Managed Agents workshop in anthropics/cwc-workshops, asks for. Claude Code does one part per request and then stops. Parts go in order, so if an earlier part is still a stub, it does that one first and says so.

The later stub functions in `agent.py` must keep raising `NotImplementedError`, even when they look easy, because the dashboard uses them to show which parts are on.

There is one exception: an explicit request for all of it. If Femi wants the four parts at once, he can type something like "build everything".